A freelance developer is building two Zoom apps. The first helps one sales rep tidy her own mailbox. The second lets an IT team manage every employee's mailbox. He wants to know whether both apps should ask for the same permission.

The two apps call for different scopes. A scope is a named OAuth permission that an app requests. The classic scopes reference in the Zoom plugin for Claude (anthropics/knowledge-work-plugins) lists two write scopes for mail:

- `mail:write` reads and writes the user's own mailbox content.
- `mail:write:admin` reads and writes "all mailboxes' content under the account, and account level settings."

The sales rep's app touches only her mailbox, so `mail:write` matches it. The IT team's app works across all mailboxes under the account, so it needs `mail:write:admin`, which also reaches account-level settings.